**Getting an object to send Claude requests from**

A TypeScript script needs a client before it can ask Claude anything, since the `messages.create` function of the Claude API is called on that client. After the Anthropic TypeScript SDK has been installed with `npm install @anthropic-ai/sdk`, the script imports `Anthropic` and constructs an instance of it with no arguments:

```typescript
import Anthropic from "@anthropic-ai/sdk";

const client = new Anthropic();
```

From that point on, the script makes calls by awaiting `client.messages.create(...)` with a model, a token limit and messages.